**The plugin marketplace I need is called `claudeai-` something. I have no repo or URL for it. How do I add it to Claude Code?**

You don't need a repository or URL for that one. A marketplace name beginning with `claudeai-` means the catalog is hosted on claude.ai, and Claude Code adds it by name. Run this in your shell:

```shell
claude plugin marketplace add --claudeai <name>
```

Adding by name applies to these claude.ai-hosted marketplaces. For a marketplace with any other name, Claude Code has no index to look it up in, so you would need its source: a GitHub `owner/repo`, a git URL, or a path.